`- Executed on tab_id:` and `- Available tabs:` are the two parts of the `Tab Context` footer, the tab summary rendered from a `browser_state` block in the Claude API's browser use tool (`browser_toolset_20260801`):

```text
Tab Context:
- Executed on tab_id: tab-1
- Available tabs:
  • tab_id tab-1: "Documentation" (https://example.com/docs)
  • tab_id tab-2: "Pricing" (https://example.com/pricing)
```

The first part shows the call's `tab_id` input if there was one, and the active tab otherwise. The second gives each tab's ID, quoted title and URL, without a `(current)` marker. An empty `tabs` list on a call with no `tab_id` yields no footer, as there is no tab to name.